**Our backend is Java and a side service is Rust. How do I attach the computer use beta header in those SDKs? Every snippet I find just says `betas`.**

The name depends on the language of the Anthropic SDK:

| SDK language | How the beta header is passed |
| --- | --- |
| Java | `.addBeta()` |
| Rust | `.add_beta()` |
| C# and Go | `Betas` |
| Other SDKs | `betas` |

This applies to the two earlier, beta versions of Claude's computer use tool. Pass `computer-use-2025-11-24` for `computer_20251124`, or `computer-use-2025-01-24` for `computer_20250124`, and make the call through the SDK's beta namespace. If the same request also declares the bash or text editor tool, those tools don't call for a beta header; the requirement comes from the computer use tool alone. The newer `computer_toolset_20260801` is sent with no beta header, through the standard client.